Anthropic's Claude changelog entry titled "The Python and TypeScript SDKs now run the tool loop for browser and computer use" is dated October 7, 2026. It is labeled Beta and lists API as the account type. The entry announces that both SDKs take over running the tool loop for developers who build on the browser use tool or the computer use tool.